An environment with Python older than 3.11, or with an `anthropic` Python SDK older than 2.2.0, falls short of what the Claude latency notebook asks for. Besides those minimum versions, the environment needs `matplotlib`, `numpy`, and `python-dotenv`, plus an Anthropic API key. Running the following line inside the notebook brings the packages up to date:

```python
%pip install --upgrade "anthropic>=2.2.0" matplotlib numpy python-dotenv
```

These are the prerequisites of "Latency Optimization on the Claude API" in the Claude Cookbook.